The developer of an editor that embeds a sandbox wants commands to write almost anywhere on macOS and Linux, apart from a short list of protected places. Listing every writable folder would be impractical.

In Anthropic Sandbox Runtime (srt), `filesystem.default` decides whether a path that no list names is writable. It is `"deny"` or `"allow"` and falls back to the top-level `default`. Reads are allowed either way.

```json
"filesystem": {
  "default": "allow",
  "denyRead": ["~/.ssh"],
  "allowWrite": [],
  "denyWrite": ["~/.aws"]
}
```

With `"allow"` (macOS and Linux), `denyRead` and `denyWrite` apply, but srt's mandatory deny paths do not. She therefore has to list whatever must stay as it is, such as the embedder's own settings, or the folder of a socket whose server runs what it is sent.